**Requests open for about 12.5 minutes, then `504` errors, at the Claude apps gateway proxy**

One or two requests lasting roughly 12.5 minutes each, followed by repeated `504` responses, form a recognizable pattern in the logs of a proxy in front of Claude apps gateway. It appears on upstreams that aren't `provider: anthropic` when a turn includes a long thinking pause. After the first response event the stream held nothing but keepalive pings, and Claude Code closed it. Give developers a higher `CLAUDE_STREAM_IDLE_TIMEOUT_MS` to fix the failing turns.